To get a competitive analysis brief on a rival company, several rivals, or a feature area, a product manager can type a slash command and follow it with the competitor or feature area to study:

```
/competitive-brief <competitor or feature area>
```

That command runs competitive-brief, one of the skills in the product-management plugin, which Anthropic publishes on GitHub in the repository anthropics/knowledge-work-plugins.